**I texted myself with the iMessage channel in Claude Code and never got a pairing code. Is it broken?**

No, iMessage doesn't use pairing codes. That flow belongs to the Telegram and Discord channel plugins. With the iMessage plugin, which requires macOS and is part of the channels research preview, a text to yourself skips the sender allowlist automatically and goes straight into your running Claude Code session.

Other contacts stay blocked until you add them by handle, meaning a phone number in `+country` format or an Apple ID email:

```
/imessage:access allow +15551234567
```

Run that at the Claude Code prompt for a contact whose direct messages you want to let through.